# The issuer check in Claude Code's MCP OAuth sign-in

When you sign in to a remote MCP (Model Context Protocol) server from Claude Code with OAuth, the browser step ends with the authorization server redirecting back to Claude Code. That redirect can carry an `iss` parameter, which names the issuer. Claude Code compares it with the issuer it expected from the server's OAuth metadata.

If the two differ, the `/mcp` server menu shows this error after the browser sign-in:

```text
Issuer mismatch in authorization response (RFC 9207): expected "https://auth.example.com", received "https://other.example.com"
```

The `expected` value comes from the metadata, and the `received` value is what the redirect put in `iss`. Claude Code does not exchange the authorization code in this case. It fails the sign-in, since an authorization server mix-up attack looks exactly like a wrong issuer arriving at this step.

A missing `iss` is treated differently from a wrong one. A redirect with no `iss` parameter passes the check. The exception is a server whose metadata sets `authorization_response_iss_parameter_supported`: for that server, an absent `iss` fails the sign-in.

Recovery starts with a second attempt from `/mcp`. An error that repeats should be reported to the server operator, because the repair belongs on the server: the issuer returned in `iss` has to match the issuer advertised in the metadata.

While the operator works on it, you can connect by starting Claude Code with `MCP_SDK_GENERATION=v1` and signing in again, which turns the check off. The cost reaches beyond the broken server. Every server loses a protection against mix-up attacks, and token requests can travel over plain HTTP, so the server-side fix is the better route.